Sending log messages and progress updates from a Model Context Protocol (MCP) server is only half of what it takes to show them to a user. The server's role is to emit the notifications, while the choice of presentation belongs to the client application. A client that wants to display them needs code that runs as they arrive, and it supplies that code as callback functions. In the Python MCP SDK these are a logging callback and a progress callback.